Meridian AI, a plugin in the Claude marketplace, has ten search tools and three others. Its search tools cover companies, deals, documents, document content, emails, interactions, meetings, notes, people and reports. Documents and document content are handled by separate tools, search_documents and search_document_content. The three tools outside the search group are get_report_data, list_filter_attributes and whoami.